Trusted status has two limits in Claude Managed Agents (beta). A trusted organization is one whose API keys and access tokens are allowed to work in your sandboxes, yet adding it leaves two kinds of call on the list to move. One kind is the Claude API calls that fail with a key from any organization. The other is calls that trigger a Claude Code routine in another organization, and that includes a trusted one.